`budget_reached` is a `stop_reason` value on the `session.status_idle` event of a Claude Managed Agents session. When the latest such event carries it, the session has paused at its session budget. In that state, further `user.message` events return a 400 error. Sending more messages will not wake the agent: only a change to the budget, or its removal, resumes the session. A handler for the `session.status_idled` webhook can detect this case by listing the session's events.